A team that has tested one particular version of its Claude Managed Agents agent may want new sessions to use exactly that version, even after newer ones appear. A bare ID string will not do this, since it resolves to whichever version is latest. Pinning requires the object form of the session's `agent` parameter, with `type` set to `"agent"` plus `id` and `version`, as in this TypeScript call:

```ts
const session = await client.beta.sessions.create({
  agent: { type: "agent", id: agent.id, version: agent.version },
  environment_id: environmentId,
});
```